Two workspaces in the same Google Cloud project do not shield their custom Agent Skills from each other's users on Claude Models on Google Cloud (Anthropic managed). The workspace division there has no effect on who may read, use or manage what each one holds. Workspace access on that platform is in the hands of the cloud provider's IAM, and the reach of an IAM role is every workspace in the project.